## Labeling Claude Code telemetry with the computer's name

Administrators who want to see which machine produced an OpenTelemetry record can have Claude Code 2.1.336 or later attach `host.name` (the computer's name) and `host.id` (its ID). In the Enterprise Admin Console, the organization's JSON does this by setting `OTEL_RESOURCE_INCLUDE_HOST` to `1` in `env`. Whatever the developer's settings or the computer's managed settings say for that variable is overridden. Leaving **OTLP endpoint** empty doesn't keep the name on the computer: it then reaches any collector named in the developer's or the computer's settings.